When you want the Anthropic Python SDK to read a file from disk itself, hand it a `pathlib.Path` or any `PathLike`; that form is also async-safe under the `AsyncAnthropic` client. To state the name and content type explicitly, build a `(filename, content, content_type)` tuple. A file already opened in binary mode is accepted too. Each of these goes in the `file` argument of the Claude Files API method `client.files.upload`, usable without a beta header from SDK 0.124.0.

```python
from pathlib import Path

client.files.upload(file=Path("report.pdf"))
```